**Q: We stash the Zoom authorization code from the callback and swap it for a token later, sometimes retrying with the same code. Now we see "Invalid grant" (4733). Caching the code should be OK, shouldn't it?**

It isn't. The OAuth token lifecycle guide in the partner-built Zoom plugin, part of Anthropic's knowledge-work-plugins GitHub repository, says an exchange that fails with "Invalid grant" (4733) means either 5 minutes passed since the code was issued or the code was already used. Delaying the exchange risks the first cause, and retrying with a code that was already exchanged triggers the second. The guide's fix is to exchange the code immediately in the callback, the handler that receives it from Zoom, and never cache it, because authorization codes are one-time use.